The bias and fairness criterion looks at how a legal summary from Claude portrays the arguments and positions in a document. To meet it, the summary should present an unbiased and fair depiction of them. It is one of six criteria to consider when assessing Claude's legal summarization, next to factual correctness, legal precision, conciseness, consistency, and readability.